Three eval→revision cycles is the default allowance before giving up on an outcome defined in a deployment's initial events, and 20 is the highest number permitted. In the Anthropic Terraform provider, that count is controlled on the `anthropic_beta_deployment` resource by `max_iterations`, an attribute of the `user_define_outcome` event inside `initial_events`. The example sets it to the ceiling.

```terraform
initial_events = [
  {
    user_define_outcome = {
      description    = "A daily order summary."
      max_iterations = 20
    }
  },
]
```